figma-context-mcp is a server for the Model Context Protocol (MCP) whose job is to expose Figma designs to Claude. It belongs to the group of popular MCP servers covering common development tools and services. Since Claude Code includes an MCP client, a developer can connect figma-context-mcp there and make Figma designs available to Claude during development work.